**Counting usage for a customer while paying yourself, in Python**

To have a `claude-opus-5-6` request count in a customer's user profile but land on your own bill, the Anthropic Python SDK gives you an implicit and an explicit route under the Linked billing beta. The explicit route goes through the beta namespace:

```python
client = anthropic.Anthropic()

message = client.beta.messages.create(
    model="claude-opus-5-6",
    max_tokens=1024,
    messages=[{"role": "user", "content": "Summarize this week's notes"}],
    betas=["user-profiles-billing-2026-10-01"],
    user_profile_id="uprof_01HV9Z",
    billing_policy={"type": "billing_policy", "bill_to": "self"},
)
```

For the implicit route, drop `betas` and `billing_policy`, keep the other four arguments, and call `client.messages.create`. If Anthropic has limited your organization to billing customers, both routes are refused with `linked_billing_required`.